While reviewing a colleague's fork of a chat demo, a security engineer asks what stops a visitor from editing the browser cookie and reading some other conversation. In the road trip planner quickstart in anthropics/claude-quickstarts, the answer is `ownedSession()` in `src/lib/client.ts`.

The app stores the ID of its Claude Managed Agents session in a cookie. That value comes from the browser and becomes an API path parameter, and the server's Anthropic credentials can see every session in the workspace. The function therefore accepts an ID only when three conditions hold: the ID resolves, the session was created on this quickstart's planner agent, and the session is still live. Every route in the app runs this check, and the README lists it among the protections that must stay in any fork.